An accountant has one client on QuickBooks and another on Xero. After finding a list of pitfalls written for the first system, he asks two things: does the list mean Anthropic advises against that product, and does it hold for his other client?

The QuickBooks report traps file in Anthropic's Small Business plugin answers both. It calls itself connector-specific: it documents the real behaviour of one connector, and it is "a gotcha list, not a preference for or against QuickBooks." On that point it refers to `connector-neutrality.md`.

For MYOB, NetSuite and Xero, the file says the same read-the-rows discipline, meaning totalling a report's rows instead of trusting its headline figure, almost certainly applies. It adds that nothing in it has been verified against those three. For the Xero client, the accountant can expect the habit to carry over, but the specific traps are documented for QuickBooks only.